**Why settings vanish or stay put after a Claude Code mod edits them**

Three surprises share one cause, the way Claude Code (v2.1.304 or later) applies a `{ value }` returned by a mod's `settings.read` hook during its own settings read. Settings that disappeared were omitted from the returned object, and omission unsets a key; building on the `value` from `next(e)` prevents that. An edit to `env` that did nothing hit a key read per source, which such a return can't affect. A changed key also gets its entire value swapped in the merged settings, and only when the replacement fits the key's schema.